**Finding out whether an administrator blocked a skills-directory plugin**

A plugin in `~/.claude/skills/` or `.claude/skills/` that managed settings block disappears without an error, so you need another signal. The sign to look for is `Enterprise managed settings` on the `Setting sources` line. Its presence doesn't tell you which restriction is active; your administrator can say whether `blockedMarketplaces`, `strictKnownMarketplaces`, or `strictPluginOnlyCustomization` affects you. To see that line, enter `/status` in a Claude Code session.